The weekly-prep-brief skill of the Common Room plugin lays out its briefing process in four steps. Step 1 is to get the week's external meetings. Step 2 is to confirm the meeting list with the user. Step 3 is to research each meeting, and Step 4 is to synthesize the weekly brief. The result is a briefing for all of a rep's external calls in the next 7 days.